The Techpool plugin in the Claude marketplace ships with two components. One is a connector named Techpool, which connects to `mcp.techpool.tech`. The other is a skill whose name is written in lowercase, `techpool`, and which is described as being for work in a company's Techpool field service operations account through the Techpool MCP server.